Anthropic's article "Building multi-agent systems: When and how to use them" ends with one piece of advice on choosing between single-agent and multi-agent systems: "Start with the simplest approach that works, and add complexity only when evidence supports it." A single-agent system runs one LLM in one context window with all the tools, while a multi-agent system splits the work across several agents with separate contexts, adding capacity at the cost of more tokens and coordination.